`sshHostSandboxUnavailable` is a beta key that Claude Desktop v6.28899.2 (2026-11-19) added for third-party (3P) deployments. With the value `refuse`, it stops new SSH sessions on all Windows hosts, and on other hosts where Claude Code's sandbox can't start. Its coverage is not complete: the help for the key lists the cases that it doesn't cover.